# Decision Guide: Which Field of the Claude Code Managed Settings Configuration Answers Your Question

The Claude API endpoint `GET /v1/organizations/claude_code/managed_settings/configuration` returns one `BetaClaudeCodeManagedSettingsConfiguration` object with five fields: `type`, `mode`, `mode_updated_at`, `rbac_group_order` and `rbac_group_order_version`. The endpoint is part of the Claude Code Managed Settings API, which is in beta and serves Claude Enterprise organizations only. Match your question to a field as follows.

**"Is this the object I expected?"** Check `type`. Its value is always `claude_code_managed_settings_configuration`.

**"Does everyone get the same Claude Code settings?"** Check `mode`. When its `type` is `organization`, the answer is yes: each member receives the organization settings, and claude.ai is where those are set. The other possible value is `rbac_groups`, where settings follow RBAC Group membership.

**"When did we last switch between those two modes?"** Check `mode_updated_at`. It holds an RFC 3339 date-time, or `null` when no change of mode has ever happened. The timestamp describes the mode, so use a different field for questions about the group order.

**"Which group takes precedence over which?"** Check `rbac_group_order`, an array of the IDs of all RBAC Groups with settings, starting with the highest precedence. Deleted groups remain in it.

**"What do I need before submitting a new group order?"** Take `rbac_group_order_version`. This opaque string changes whenever `rbac_group_order` does, and you send it back with the new order. Because it is opaque, pass it along unmodified and read no date or sequence number into it.